Amara writes posts for a public library's events. A patron told her that a recent announcement was hard to follow, and she now wants a second look at her wording, her instructions to the designer and her captions before the next post goes out.

One skill in the Social Posts Skills - Automations.app plugin, listed in the Claude marketplace, is made for this: social-accessibility-review. The listing says it reviews organic post copy, visual briefs and captions for content that is clear, inclusive and understandable. A visual brief is the written description of the image or graphic a post needs. The skill also provides actionable corrections, so the review comes with changes she can make. Amara's three pieces of material, the post text, the designer's brief and the captions, match the three things the skill examines.